**A 72% cut in time-to-qualified-lead and 3-5x productivity gains**

Sales teams saw a 72% reduction in time-to-qualified-lead, and customers saw productivity gains of 3-5x across their go-to-market and support workflows, according to an Anthropic customer case study. Both numbers describe Claude-powered AI agents built on Lindy, the automation platform that adopted Claude Sonnet 3.5 as its default model.